`data`, in the example response of the Claude API's beta Managed Agents endpoint List Agent Versions, holds full agent objects. An item has `"type": "agent"` and an integer `version`, such as 1. Its other fields are `id`, `name`, `description`, `model`, `system`, `tools`, `skills`, `mcp_servers`, `metadata`, `multiagent`, `execution_identity`, `created_at`, `updated_at` and `archived_at`. A shortened excerpt:

```json
{
  "id": "agent_011CZkYpogX7uDKUyvBTophP",
  "name": "My First Agent",
  "type": "agent",
  "version": 1
}
```